Where can database credentials go without blocking startup of an upgraded self-hosted Claude Managed Agents server? No matter which release you came from, `password=` embedded in some other value isn't accepted, and neither is a colon (`:`) within the username. That leaves three valid homes for the password: the position following the username in a URL, the `password` key, and `PGPASSWORD`.